**Q: Finance wants one reporting job for usage and spend that spans our Claude Console org and our Claude Enterprise org. Which API can serve both?**

The Usage and Cost Analytics API is the one both have in common. A Claude Console (Claude Platform) organization gets its usage and cost reports through that API. A Claude Enterprise (claude.ai) organization has two options: the same Usage and Cost Analytics API, or the Claude Enterprise Analytics API.

For a job spanning both, building on the Usage and Cost Analytics API therefore covers each organization, while the Claude Enterprise Analytics API is an additional route on the Enterprise side only. Your job will still need separate credentials, since Claude Console and Claude Enterprise organizations authenticate with different Admin API keys.